**How to check a change on a cloud device with the Revyl plugin for Claude**

These steps use Revyl, a Claude plugin for working with an organization's apps and with live iOS and Android cloud devices.

1. **Connect.** Sign in with your Revyl account and choose the organization you want to connect. You do not need an API key, and nothing has to be installed locally.
2. **Find the app.** Ask Claude to list your organization's apps. The plugin can show the latest builds alongside them.
3. **Look at the map.** If you want to see where the change sits, have Claude open the app's map in Revyl Atlas, which Revyl describes as a team's shared record of how its software behaves. The map covers the app's screens and flows.
4. **See what is already running.** Claude can check which device sessions are active.
5. **Ask for a device.** Starting an iOS or Android cloud device uses your organization's device time. For that reason, Revyl's marketplace listing says Claude starts one only when you ask, so make the request yourself.
6. **Capture a screenshot.** With the device running, ask Claude for a screenshot to check the change.
7. **Stop the device.** Claude can stop a live device as well as start one, so ask it to end the session when you have finished checking.